**New to agents here. Where can I see a small, complete project that combines Claude's thinking with tool calls?**

Look at "Build an agent that thinks across tool calls", an example in the Claude Platform thinking documentation. It has you build a small inventory agent. That agent reasons between its tool calls, and it holds on to its reasoning from one conversation turn to the next. The address is https://platform.claude.com/docs/en/build-with-claude/thinking/examples/think-with-tools-across-turns.

Thinking means the work Claude does before it answers, and a response carries it in thinking blocks. One rule to learn alongside the example: during a tool loop, you must store those blocks and send them back to the Claude API. In other turns, sending them back is recommended.